**Claude Tag: what it is and how Anthropic's teams have used it**

Claude Tag is the Anthropic product that brings Claude into chat tools like Slack. A person tags @Claude in a thread, just as they would tag a colleague. Claude takes in the context of that conversation, completes the task, and posts its answer or results back in the same thread.

Tagging is not the only way Claude enters a conversation. Claude Tag can also follow conversations and decide when to participate. For that decision it draws on three things: the context available to it, its memory, and the standing instructions it has been given.

Anthropic described its internal use of the product in "How Anthropic employees use Claude Tag," an article by Aleksandra Todorova dated August 28, 2026. According to that article, teams at the company had been using Claude Tag over the previous several months for three kinds of work:

- self-serving data analysis in shared channels
- working through support tickets
- helping find the root cause of tricky bugs

The article also said that Anthropic had assembled more than a dozen use case examples for Claude Tag, inspired by its own work and accompanied by specific prompts and setup instructions. In the article itself, three internal workflows were highlighted: producing customer-ready collateral, compiling weekly issue reports, and running legal review. It included prompts that employees had used so that readers could borrow or adapt them.